# Design note: how long a chat's artifact lives in Claude Desktop on 3P

## Baseline

When a chat in Claude Desktop on third-party (3P) has been idle for the days set in `chatSessionRetentionDays`, the app deletes the chat together with its outputs, its copies of attached files, and the live artifacts that Claude created in it. A live artifact is an interactive page. Those from chats deleted before version 4.16336.0 stay on the device. Two exceptions modify the baseline, and both cover designs and decks as well.

## Exception 1: recent use (20.10192.0 or later)

If the user or Claude opened or changed the artifact within the period, it outlives the chat, and the app deletes it later, when nobody has opened or changed it for that period. A scheduled task's run that is due or under way extends this by up to 30 days. From 20.12914.0, the same 30-day limit also covers the time after a run fails, or starts without one of the task's folders or the bootstrap server's settings, until a run of that task ends well. Before 20.10192.0, an artifact in use is still deleted with its chat.

## Exception 2: shared edits (20.3155.0 or later)

The outcome depends on who deletes the chat.

- **The app deletes it:** an artifact that another chat also changed goes with the last of those chats, or later if it is still in use. Before 20.10192.0, a change from a task or a Code session doesn't keep it.
- **The user deletes it:** the artifact stays if another chat, a task, or a Code session also changed it. Where another chat made the change, automatic deletion can still remove the artifact with the last of those chats.